**Sending `system` or `tools` again on a continue turn**

Code that attaches the system prompt and tool definitions to every request fails on the second turn of a message thread, the beta Claude Messages API feature that stores a conversation on the server. A continue request containing `system` or `tools` is rejected with status 400. So is one that forgets the previous response's `id`, like this:

```json
"thread": {"type": "continue"}
```

These are examples rather than a full list. What they share is a 400 error that carries no `error_code`.